Four header values of 4,096 bytes each would be too much for one Claude API OpenTelemetry destination, the endpoint that receives exported spans. Each value is within its own maximum of 4,096 bytes, but together they already reach 16,384 bytes before any names are added, and 16,384 bytes is the cap on all header names and values combined. A name can be up to 128 bytes, and a destination can have up to 20 request headers.